When a rep wants to break into a new account, get a stuck one unblocked, or win one outright, a partner may be the way to do it. Identifying which partner can help, settling on the particular co-sell play and writing the outreach that starts it are the steps handled by `crossbeam-co-sell-copilot`. This skill is one of those included in Crossbeam Skills, a Claude marketplace plugin for partnership and go-to-market teams.